**Our Vault team allows neither AppRole nor Kubernetes auth. Are we stuck?**

*We'd still like our self-hosted agents' credentials to live in HashiCorp Vault.*

There's a third option. The HashiCorp Vault `secret_store` of a self-hosted Claude Managed Agents server accepts `token_file`, which is meant for any Vault login method besides `approle` and `kubernetes`. Run Vault Agent beside the server, and configure it to write its token to the path that you give in `token_file`:

```yaml
secret_store:
  type: hashicorp_vault
  address: https://vault.internal:8200
  prefix: cma-server/prod/
  token_file: /run/vault/token
```

Set exactly one login method, so a block with `token_file` contains no `approle` or `kubernetes` entry.